**A session I don't recognize is in our list**

*There's a Claude Managed Agents session in our workspace that nobody on today's call remembers launching. Can I see whose it is without writing a script?*

Yes. Go to the Sessions page in the Claude Console at `platform.claude.com/sessions` and read the **Created by** column, which shows who started each session.

The page lists every session in the workspace, with status, agent, token usage, cost and creation time beside the creator, so you can see when it was created too. Selecting the session opens the session viewer, a beta tool for inspecting what the agent did. The viewer is accessible only to Developers and Admins.